A technical writer opens a plugin folder for the first time and wants to know where Claude finds its instructions and whether it reads everything at once. The folder holds the QuickDesign CLI skill, from the `quickdesign` plugin in Anthropic's claude-plugins-community repository.

It has four parts. `SKILL.md` carries the cardinal rules, the decision tree and navigation. `references/` holds model-agnostic concepts, such as `voice-continuity.md`. `pipelines/` contains multi-step workflows, including `ugc-video.md`, the canonical multi-segment talking-avatar method. `models/` has one card per model with gotchas and prompt skeletons, such as `nano-banana-2.md`. On the writer's second question, the skill says the cardinal rules are the only thing that should always be in active context. For a specific request, Claude is told to jump directly to the relevant file in `models/` or `pipelines/`.